**Q: Node service here, plus a Python worker. Claude often asks for several record lookups per turn. What do I use to overlap them?**

Use `Promise.all` in Node and `asyncio.gather` in Python. The Claude API lets you decide how to run the `tool_use` blocks (tool requests) in one turn, and concurrent execution lowers latency. It is usually safe when the operations are independent and read-only, as record lookups typically are. In Python, with `run_tool` as your own async function:

```python
outputs = await asyncio.gather(
    *(run_tool(t.name, t.input) for t in tool_uses)
)
```

Here `tool_uses` is the list of `tool_use` blocks from the response. Afterwards, return every `tool_result` in one user message. Tools with side effects, shared state or ordering requirements might be better run sequentially, and computer use and browser use batches must run in order.